A bare `'deny'` blocks a tool call in Claude Managed Agents but carries no explanation for the model. When the client wants the agent to know the reason, for example that a command was aimed at the wrong branch, it can include a string in the same `user.tool_confirmation` event, and that string is surfaced to the agent. Supplying it is never mandatory, and it is not used with `result: 'allow'`. The field is called `deny_message`, as in this TypeScript object:

```ts
const refusal = {
  type: 'user.tool_confirmation',
  tool_use_id: event.id,
  result: 'deny',
  deny_message: 'Run this on the staging branch instead.',
}
```